# Reading and writing compared: Zoom Events sessions and ticket types

Zoom's classic OAuth scopes, the named permissions that an app can hold, divide both sessions and ticket types into a read side and a write side. The comparison below follows the classic scopes reference in the Zoom plugin for Claude, a partner-built plugin in Anthropic's knowledge-work-plugins repository.

For sessions, the read scopes are `zoom_events_sessions:read` and `zoom_events_sessions:read:admin`, described as "View event session information". The write scopes are `zoom_events_sessions:write` and `zoom_events_sessions:write:admin`, described as "View and manage event session information".

| Subject | Session read APIs | Session write APIs |
|---|---|---|
| Session | List sessions; Get the session information | Create a session; Update a session; Delete a session |
| Reservations | List session reservations | Add session reservations; Delete session reservations |
| Polls | List session polls | Create or update session polls |
| Interpreters | List session interpreters | Create or update session interpreters |
| Livestream | Get session livestream configuration | Update session livestream configuration |
| Join token | Get ticket session join token by Event ID and Session ID | None listed |

The join token is the one subject in the table with a read API and no matching write API.

Ticket types show similar symmetry. `zoom_events_ticket_types:read` and `zoom_events_ticket_types:read:admin` carry the description "View all event ticket types", and `zoom_events_ticket_types:write` carries "View and manage event ticket types".

| Subject | Ticket type read APIs | Ticket type write APIs |
|---|---|---|
| Ticket type | List ticket types | Create an event ticket type; Update ticket type for an event; Delete a ticket type |
| Event questions | List registration questions for an event | Update registration questions for an event |
| Ticket type questions | List registration questions for ticket type | Update registration questions for ticket type |